`[SFTP_UNAVAILABLE]` and `[SFTP_NOT_STARTED]` are codes that Claude Desktop can show under **View details** when setup of an SSH remote session fails on the host. For `[SFTP_UNAVAILABLE]`, enable `Subsystem sftp` in the host's `sshd_config`. For `[SFTP_NOT_STARTED]`, worded as `SFTP doesn't start on <host>`, open a terminal on the device that runs Claude Desktop and run `sftp` with the same host to see what stops it. The settings and files that the message names are the next things to check.